`files.json`, the index in a ZIP archive of an Artifact version's files from the Compliance API's Download Code Artifact Content endpoint, includes these fields:

- `artifact_id`: the Artifact ID, as in the request.
- `version_id`: null.
- `title`: the version's title, or the version's ID when no title is kept.
- `created_at`: when the version was published (RFC 3339, UTC), or null when unknown.
- `files`: entries for the files in the archive.
- `omitted_files`: the version's files that were left out.